A developer at a bakery chain is writing the screen where staff see incoming cake orders. Her code needs to read order records stored on Base44, call a server-side function, and reach an AI agent the team set up. She needs to know which library carries those requests.

That library is the base44 SDK, and the base44-sdk skill in the Base44 plugin for Claude covers it. The plugin's listing calls the SDK "the library to communicate with base44 services." In a project it is used to communicate with remote resources, which the listing names as entities, backend functions, realtime actors and AI agents. Her order records, her function call and the team's agent all sit among those resource types, so the SDK is the piece her code uses to reach them. The plugin describes its SDK development skills as JavaScript/TypeScript.